`kubectl create secret generic` stores a new connect token for a Helm install of a Claude Enterprise MCP tunnel when you create the token's Secret yourself. Put the token in a new Secret, not the existing one. The command below prompts for the token, pipes it into a Secret whose name ends in a timestamp, and `kubectl` prints that name. Replace `mcp-tunnel` if your install has another name.

```bash
(
  printf 'Connect token: '; read -rs TOKEN; echo
  [ -n "$TOKEN" ] && printf %s "$TOKEN" |
    kubectl -n mcp-tunnel create secret generic "tunnel-connect-$(date +%Y%m%d%H%M)" \
      --from-file=connect-token=/dev/stdin
)
```